Older data stays where it was written until it expires, and earlier traffic gains no coverage after the fact. Keep that timing in mind when moving beyond Legacy ZDR (Zero Data Retention) on Claude Models on Google Cloud (Anthropic managed) or Claude Platform on AWS. On those two platforms the step is to create a new workspace and choose, during creation, **Enterprise Frontier Safeguards** (EFS), the beta offering that applies only once its setup takes effect.